**Why one change per round falls short when the target is speed**

A developer who wants a faster Claude API app may reach for eval hill-climbing: edit one thing, rerun a fixed eval, compare scores, repeat. That loop cannot measure several settings jointly. Making the app faster calls for measuring model, effort and thinking as a group, picking the strongest configurations, and then testing the other candidate changes in combination on top of them. The procedure that does this is a dedicated latency search, which should be understood before any rounds are planned.